**Q: "Set up technically for success" is vague. What does Anthropic's AI-native SDLC article actually mean by it?**

In "The path to an AI-native SDLC" (December 17, 2026), that prerequisite has three concrete parts. First, tests and the build run with one command, so Claude can check its own work. Second, any code check you repeat by hand should be made into a verification skill. Third, Claude can query at least one internal system through a tool your team designed, such as an MCP server. The authors say this gives Claude the internal knowledge of your stack, company and domain.